**How to drain a self-hosted work queue from Go**

This procedure covers the Go SDK half of webhook-driven wake in Claude Managed Agents: a `session.status_run_started` delivery has been verified, and a self-hosted environment's queue must now be emptied. It assumes an existing `client`, an environment `worker`, and the environment's ID and key.

**1. Start a goroutine off `context.Background()`.** The drain runs in the background while the HTTP handler acknowledges the delivery.

**2. Build the poller** with `environments.NewWorkPoller`.

**3. Loop over `poller.Next()`** and call `worker.HandleItem` for each item. Go offers no `RunOne` convenience, so this loop is the way to service claimed work.

```go
go func() {
    ctx := context.Background()
    poller := environments.NewWorkPoller(ctx, client, environments.WorkPollerOptions{
        EnvironmentID:      environmentID,
        EnvironmentKey:     environmentKey,
        BlockMs:            param.Null[int64](),
        ReclaimOlderThanMs: param.NewOpt[int64](2000),
        Drain:              true,
        AutoStop:           param.NewOpt(false),
    })
    for poller.Next() {
        item := poller.Current()
        worker.HandleItem(ctx, environments.HandleItemOptions{
            WorkID:         item.ID,
            EnvironmentID:  item.EnvironmentID,
            SessionID:      item.Data.ID,
            EnvironmentKey: environmentKey,
            WorkSecret:     item.Secret,
        })
    }
}()
```

Three poller options shape the drain. `Drain: true` ends the iteration when the queue is empty, and a null `BlockMs` makes polling non-blocking. Webhook-driven wake uses the two together, and they correspond to `drain=True` and `block_ms=None` in Python. `ReclaimOlderThanMs`, set here to 2000, re-claims items leased to a dead worker; Python writes it `reclaim_older_than_ms=2000`. Each option has its own Go spelling: `param.Null[int64]()` for the null, `param.NewOpt[int64](2000)` for the number, and a plain boolean for `Drain`.

The handler options come mostly from the item. `item.ID` is the work ID, `item.Data.ID` the session ID, `item.Secret` the work secret and `item.EnvironmentID` the environment ID. Python and TypeScript name the first three `work.id`, `work.data.id` and `work.secret`.